The Dockerfile in the Zoom plugin's S2S (Server-to-Server) OAuth with Redis example, from anthropics/knowledge-work-plugins, packages the Express app for Docker deployment. It builds from `node:18`, uses `/app` as the working directory, copies `package*.json`, runs `npm install`, copies the remaining files and starts the container by running `index.js` with Node.

```dockerfile
# Dockerfile
FROM node:18
WORKDIR /app
COPY package*.json ./
RUN npm install
COPY . .
CMD ["node", "index.js"]
```